**Q: If I sort my Claude Code plugin's command files into subfolders, what do users type to run them?**

A command file's path determines its name. A Markdown file saved at `commands/<file>.md` runs as `/<plugin>:<file>`, and a subdirectory contributes one more colon-separated segment. In a plugin named `my-plugin`:

```text
commands/about.md       ->  /my-plugin:about
commands/db/migrate.md  ->  /my-plugin:db:migrate
```

Command files accept the same frontmatter that skills do, so a field such as `description` goes at the top of the file just as it would in a `SKILL.md`. Commands are the older format, and skills supersede them for new work, so this layout matters mostly for files you're moving over from `.claude/commands/`.